A person who wants to see their DocuGen credit, or find out where one of their documentation sessions stands and what its delivery facts are, can do so from Claude Code. The tool for these lookups is a read-only plugin in the Claude marketplace. Its name is Fibtec DocuGen, and its listing notes that DocuGen is in pilot, with access by request.